**Q: I keep seeing lines like `WAVE n FLOOR f` in my siege run. What do those numbers mean, and how is that different from CONCLUDE?**

Both are verdicts that the `ledger.py` script prints at the check step of `/math-proof:siege` (math-proof plugin, Claude Code). `WAVE n FLOOR f` sends round r on to its wave of workers, using the query files `DIR/round{r}_q1.md` to `DIR/round{r}_q{n}.md` in the run directory DIR. So n is the number of queries, and f is the fewest of them that may come back answered or partial. `CONCLUDE` instead ends the round loop and moves to the proof tail, the closing steps that produce `proof.md`. On either verdict, `DIR/round{r}_summary.md` is copied over `DIR/summary.md`.